**Worked example: planning a quarterly report pipeline with Agent Skills**

A team wants Claude to turn sales figures into a set of quarterly documents through the Claude API. The developers write the integration in Claude Code. Here is how Agent Skills, the packaged capabilities that Claude loads when relevant, map onto the project.

**The deliverables.** Anthropic's four pre-built Skills cover them all. The Excel Skill (`xlsx`) analyzes the data and generates a report with charts. PowerPoint (`pptx`) builds the presentation and edits its slides. Word (`docx`) drafts and formats the written summary, and PDF (`pdf`) generates the formatted final report. In the Messages API, the team lists each Skill's `type` and `skill_id` in `container.skills` and includes the code execution tool, since Skills run in its container.

**The development work.** The document Skills are not available inside Claude Code, but another Anthropic Skill is. The Claude API skill comes bundled, giving Claude up-to-date reference material for the API, documentation for the SDKs, and best practices in eight programming languages. It is open source, and Anthropic's skills repository (github.com/anthropics/skills) offers it for installation as well.

**The house style.** The team writes one custom Skill for its report conventions and uploads it through the Skills API (`/v1/skills` endpoints). The organization is on Claude Enterprise and has Skill content scanning turned on, yet this upload is outside it. Scanning handles custom Skills uploaded in claude.ai and Claude Cowork, and excludes the Skills API and the Claude Console.

**What is retained.** The custom Skill's definition and the execution data from pipeline runs follow Anthropic's standard data retention policy. Agent Skills is not covered by zero data retention (ZDR) arrangements.